**The same document counts as more tokens on `claude-mythos-preview` than on Claude Opus 4.5. Is that a bug in my counting code?**

Probably not. The two models split text differently. Claude Mythos Preview (`claude-mythos-preview`) shares a newer tokenizer with Claude 4.7 and later models, and that tokenizer yields approximately 30 percent more tokens from identical text than the one in earlier Claude models such as Claude Opus 4.5. A tokenizer is the component that cuts text into tokens, the units the Claude API bills for. As a rough illustration, a document that measures 10,000 tokens on an earlier model would land near 13,000 on the newer tokenizer. The 30 percent figure is approximate, so confirm the real number with Token counting and the ID of the model you are calling.